**Q: Am I right that Claude is meant to show a whole batch of Canva designs together, not one under another with a heading for each?**

Yes. The social-content-engine skill in Anthropic's small-business plugin tells Claude to put all the designs in one grouped response. Its reasoning is that a grouped batch triggers Cowork's side-by-side carousel, which renders correctly, whereas listing each design as its own image block produces broken gray "Show Image" placeholders. Below the carousel goes a single prompt asking the owner which design to keep. The skill's example reads:

```
Here are 4 hero designs for Week 1. Scroll through the carousel
above and let me know which one to keep.
```